Reading and writing have different consequences inside a PHP tool loop on the Claude API. With the SDK's beta tool runner, a modification made in the `foreach` body means the next request is built from your modified state, and the runner does not add that turn's assistant message or tool results on its own. Both `setMessagesParams()` and `pushMessages()` count as such a modification. For inspecting the current state, the method is `getParams()`:

```php
foreach ($runner as $message) {
    $current = $runner->getParams()['maxTokens'];
}
```